**Update Federation Rule (Claude API)**

`POST /v1/organizations/federation_rules/{federation_rule_id}` is the Claude API's Update Federation Rule endpoint. It partially updates a workload identity federation rule, the authorization rule that binds an external OIDC identity to Anthropic. The path parameter `federation_rule_id` is the ID of the rule to update, and the response is the `FederationRule` object. In the example, `$ACCESS_TOKEN` holds an OAuth access token with the `org:admin` scope.

```bash
curl https://api.anthropic.com/v1/organizations/federation_rules/$FEDERATION_RULE_ID \
    -H 'Content-Type: application/json' \
    -H 'anthropic-version: 2026-10-21' \
    -H "Authorization: Bearer $ACCESS_TOKEN" \
    -d '{"description": "Deploy pipeline rule"}'
```